**Testing a self-hosted script against the hosted service**

*My script for our self-hosted Claude Managed Agents server includes `self-hosted-files-2026-12-09`. Before our file store is ready, I'd like to try it on Anthropic's hosted service. An extra beta just gets ignored there, right?*

It isn't ignored. The hosted service refuses `self-hosted-files-2026-12-09`, so remove it for that test and send it only to your own server. Put it back when you return to the self-hosted server, which does the opposite: it returns a `400` error if a request uploads, lists, reads, downloads or uses a file without the beta. A script that targets both therefore has to choose whether to include the beta based on where the request is going. On a self-hosted server, the Files API is in preview and stays off until you provide a file store.